Refunds are outside the scope of fallback credit. The Claude Platform beta (header `fallback-credit-2026-07-01`) lowers the price of cached tokens on the retry that goes to another model after a refusal, and its effect is limited to that retry. It does not refund the refusal itself, and it does not refund server tools that ran before the refusal. Which refusals are billed at all is determined by refusals and fallback pricing.